A homework-help platform shows a Stop button beside each helper agent. Students often click it late. Usually nothing happens, but now and then the backend logs a 400 error, and the developer wants to know what separates the cases.

The thread's state decides. In Claude Managed Agents (beta), the button sends a `user.interrupt` event whose `session_thread_id` names a child thread, meaning a thread other than the primary one. If that child is idle with a stop reason of `end_turn` or `budget_reached`, the interrupt is a no-op, so a late click on such a helper is harmless. If the named thread is terminated, the interrupt returns a 400 error.

The backend should handle that 400 response, and the interface can hide the button for terminated threads. In Python, `client.beta.sessions.threads.list(session.id)` yields each thread with its `status`.